**Got `stop_reason="pause_turn"` mid-search. What do I send back?**

Treat it as a checkpoint and call the Messages API again. The Claude Cookbook's Python agentic search loop does two things on each round trip. It persists the code-execution container so sandbox state survives across turns, and it trims history from before the last compaction after appending the assistant's content.

```python
if getattr(response, "container", None) is not None:
    request["container"] = response.container.id
messages.append(
    {
        "role": "assistant",
        "content": [b.model_dump(exclude_none=True) for b in response.content],
    }
)
messages[:] = truncate_to_last_compaction(messages)
```

`truncate_to_last_compaction` is the notebook's own function for dropping pre-compaction history. The loop returns its result on `end_turn`, continues on `pause_turn` or `max_tokens`, and raises an error for any other stop reason.